Solo developers in the Claude Console have one extra step ahead of reading or replacing an IP allowlist by API. The beta allowlist endpoints of the Admin API take a credential tied to an organization, and which credential applies depends on the organization's type. Anyone who has an individual Console account therefore sets up an organization first, and only then obtains a credential such as an access token with the `org:admin` scope.